# Independent proof in the code-modernization plugin

A modernized program is useful only if it still behaves like the program it replaces. Anthropic's code-modernization plugin for Claude Code promises, in its README, "proof that the new code behaves like the old", and the changelog for version 1.0.0 assigns that work to a command named `modernize-verify`, under the heading "Independent proof."

## What the command runs

Three kinds of checks feed the proof. The tests are run again from clean. The user's own canary is run again. The command also tries inputs that nobody used.

## How the verdict is reached

Every module receives exactly one verdict, drawn from three values: PROVEN, PARTLY PROVEN or NOT PROVEN. A script computes the verdict, and it does so from files that it parses itself.

## How outputs are compared

Floating-point output can be compared within a tolerance, meaning a margin inside which two numbers count as matching. The plugin's condition is that the tolerance is declared and justified. Masks and approvals are listed in the result of the comparison, so a reader of that result sees them next to the outcome.

## What happens to a difference

When the proof finds that old and new behavior differ, the tool does not accept the difference on its own authority. Acceptance belongs to a person, and it is given once per input. The changelog states the rule this way: "A difference the proof finds is accepted once per input by a person, never by the tool."